An HTTP 404 when listing Claude Tag Slack channels can come from how the Slack workspace is owned. A workspace that belongs to the organization solely by way of a Slack Enterprise Grid yields this status for as long as it has not been set up. The rule belongs to the Claude API's beta List Slack Channels endpoint, whose path is `/v1/organizations/claude_tag/slack_channels` and whose method is GET.